**If an incoming item turns out to be serious enough to track as a matter, the litigation-legal triage passes it on to matter intake with details already filled in. Do I have that right?**

That's right. In the litigation-legal plugin of Anthropic's anthropics/claude-for-legal repository, when an item in the `inbound/` folder should itself become a tracked matter, the triage hands off to `/matter-intake` with fields pre-populated. A matter is then created, and its `matter.md` file cross-links back to `inbound/[slug]/`, the folder that holds the item's original document and its `triage.md` analysis (the slug is the item's short folder name). This handoff applies only to items that should become matters; not every inbound item does.